**Q: Provider lookup fails in the prior-auth-review-skill. What does the user get told?**

When an MCP or WebFetch lookup has an issue, the skill from Anthropic's anthropics/healthcare repository tells Claude to explain two things: what went wrong and what happens next. Its example concerns the NPI MCP Connector, which verifies healthcare providers, and reads: "NPI verification failed - Provider NPI not found in database. This will result in automatic DENY per policy." The skill's README, however, states that in default mode the AI recommends only APPROVE or PEND, that decision logic is configurable in `rubric.md`, and that all recommendations require review by appropriate professionals before becoming final.